For spans created by a child process to sit under Claude Code's trace tree, the process needs to know its parent trace. Claude Code handled this for subprocesses of the Bash tool in releases 2.1.97 and 2.1.98, dated April 8 and April 9, 2026. Provided that OTEL tracing was turned on, those subprocesses inherited an environment variable for the purpose, the W3C `TRACEPARENT`.